A teaching assistant named Mateo is preparing a shell lesson with Claude Code. He assumes that a delete command handed to another shell as a quoted string is just text, and that nothing inspects it before it runs.

Claude Code does inspect it. Its critical-path check, which protects directories such as the filesystem root, the home directory, and the working directory from `rm` and `rmdir`, reads inline scripts. An inline script is one passed with `-c` to `sh`, `bash`, `zsh`, or a similar POSIX shell:

```bash
bash -c 'rm -rf ~'
```

Mateo should know two limits. The check can miss some commands. Also, the sandbox's auto-allow mode can approve some removals that the check recognizes inside inline scripts, with no prompt. That applies outside plan mode, and from v2.1.345 outside auto mode.